**Stopping MCP tool descriptions from using main-conversation context**

An MCP server's tool descriptions take up context in the conversation that has the server. When only a subagent needs those tools, the Claude Code main conversation doesn't have to carry them. Leave the server out of `.mcp.json` and write its full definition in the subagent's frontmatter. The place for it is the `mcpServers` field, as an inline entry, which keeps the server away from the main conversation altogether.